Kenji has just taken over quality assurance at a company that runs virtual fitness classes. Its site has a Zoom diagnostics page, and he wonders where the team should track which browsers it covers and how often that list needs another look.

The Probe SDK validation notes in the partner-built Zoom plugin for Claude, in the repository anthropics/knowledge-work-plugins, give a direct recommendation: "Keep browser matrix in your own QA docs and update quarterly." A browser matrix is a table of the browsers a team tracks for testing.

So Kenji's team owns the matrix, stores it in its own QA documentation and revises it every quarter. The advice is one of three recommendations that came with validating the `zoom/probesdk-web` sample for the Zoom Probe SDK. The others are an adapter layer for diagnostic report fields and a shared utility for renderer options.